**`tool_search_tool_regex_20251119`: query format and limit**

`tool_search_tool_regex_20251119` is the regex variant of the Claude API's tool search tool, which lets Claude find tools in a catalog and load them on demand. With this variant, Claude 4.5 and later models write Python `re.search()` patterns, not natural language queries. Matching ignores case, and a pattern can be at most 200 characters long. The pattern appears in the `input` of Claude's search call, as in this JSON:

```json
{
  "type": "server_tool_use",
  "id": "srvtoolu_01ABC123",
  "name": "tool_search_tool_regex",
  "input": { "pattern": "weather", "limit": 10 }
}
```